`terraform output -raw session_request` prints a request body for starting a Managed Agents session:

```bash
terraform output -raw session_request
```

It works with the `managed-agents/coding-agent` example in the `anthropics/terraform-provider-anthropic` repository on GitHub, which renders the entire body as an output called `session_request`. The printed body can be passed to the SDK's method for creating a session.